Imani, a recruiter, has just installed the browser extension that lets Claude work on web pages, and she wants it to brief her on tomorrow's interviews. She isn't sure what has to be ready first, or whether she must copy her invitations and emails into the chat.

With Claude in Chrome, Claude reads her calendar and email directly in the browser. The required setup has three parts. Google Calendar must be open and showing tomorrow's date. Gmail must be open in another tab. Imani must be logged into both. Once she sends her request, Claude navigates between the two tabs, cross-referencing attendees, email threads and meeting details to gather context for each meeting.